Before rolling Claude out to his company, IT administrator Rob fields a question from a manager: could an intern use it to open a folder that was never shared with them? With the Google Workspace connectors, the answer is no. Each user must authenticate directly with their Google account first, and Claude can access only the Gmail, Calendar, and Drive data of that connected account. Claude mirrors the user's existing Google permissions and sharing settings, so nobody reaches information they couldn't already reach in Google Workspace. Rob can add that Claude accesses the data only when the user explicitly asks a question or requests an action that needs it, and retrieves the minimum information needed. On Team and Enterprise plans, an Owner or Primary Owner must enable the connectors before users can authenticate.